Roughly one or two more frontier-model calls per task, none of them off the critical path, account for the added wait in an advised coding run on Anthropic's internal agentic-coding benchmark. The extra calls are advisor consultations, in which the model doing the work asks a second model for advice. This latency cost describes the pairing of Claude Opus 5.5 as executor with Claude Fable 5.1 as advisor.